**Q: I've seen both `openshell` and `openshell-policy` under the self-hosted sandbox demos in claude-quickstarts. What does the second one add?**

The `openshell-policy` quickstart, at `managed-agents/self-hosted-sandboxes/openshell-policy` in the anthropics/claude-quickstarts repository, is a reference for governing network access when several kinds of Claude Managed Agents run in NVIDIA OpenShell sandboxes. The plain `openshell` quickstart runs each session's tools in an OpenShell sandbox and hands every session the same `policy.yaml`. The policy quickstart builds on it with three additions. A ceiling is a signed file per kind of agent stating its maximum network access. A proof shows that a sandbox's policy allows nothing beyond that ceiling. A record logs every proof, decision, stop and policy change, along with the connections OpenShell allowed or denied.